To charge each law-firm client for research, a legal marketing agency has been guessing how many online lookups Claude made by counting the links in its answers. The guesses are unreliable.

The Claude API already reports the figure. Each response has a `usage` object, and the web search and web fetch tools record their activity there under `server_tool_use`:

```json
{
  "usage": {
    "input_tokens": 105,
    "output_tokens": 6039,
    "cache_read_input_tokens": 7123,
    "cache_creation_input_tokens": 7345,
    "server_tool_use": {
      "web_search_requests": 1
    }
  }
}
```

When Claude retrieves a page with web fetch, the entry is `"server_tool_use": {"web_fetch_requests": 1}`. The same object carries `input_tokens`, `output_tokens`, `cache_read_input_tokens` and `cache_creation_input_tokens`, so the agency can log the request counts and all four token counts per client from one place.